A mobile developer receives a bug report about a payment screen whose code belongs to another group. She can reproduce the fault, but she doesn't know where to look, and the owning group has a long queue.

Anthropic's Product Engineering team described a way through this in "How Anthropic teams use Claude Code", published July 24, 2025. The team called Claude Code, an agentic coding tool, their "first stop" for any programming task. They asked it to identify which files to examine for bug fixes, features or analysis, which Anthropic said eliminated the time-consuming work of gathering context by hand.

For bugs in unfamiliar codebases, the team asked Claude: "Can you fix this bug? This is the behavior I'm seeing". They then reviewed the proposed solution themselves. Anthropic reported that this gave the team confidence to tackle such bugs without needing to rely on other engineering teams for assistance.